**Opus, Sonnet and Haiku IDs on Claude Models on Google Cloud (Anthropic managed)**

The Opus, Sonnet and Haiku families appear on Claude Models on Google Cloud (Anthropic managed) under these model IDs:

- **Opus:** `claude-opus-5-6`, `claude-opus-5-5`, `claude-opus-5`, `claude-opus-4-8`, `claude-opus-4-7`, `claude-opus-4-6`, and `claude-opus-4-5-20251101` (deprecated)
- **Sonnet:** `claude-sonnet-5-6`, `claude-sonnet-5-5`, `claude-sonnet-5`, `claude-sonnet-4-6`
- **Haiku:** `claude-haiku-5-5`, `claude-haiku-4-5-20251001`

That makes seven Opus models, four Sonnet models and two Haiku models. Claude Opus 4.5 is the deprecated one.